**My eval cases for a Claude app were sampled from production transcripts, and the owner is about to approve them. Besides "are these representative?", is there anything to ask?**

Ask whether they are comfortable with this exact set of cases living in their repository. When eval inputs come from production data, the input approval step is the point to confirm that. Agreeing earlier to use production transcripts as a source was a decision about where inputs come from, while at approval the owner is looking at the specific cases that will be stored. Raise it in the same review as representativeness, missing cases and irrelevant cases, and don't proceed until the owner has looked at the inputs and said yes.